Session or authentication binding ties a task to the session or auth context that created it. SEP-1686, the Model Context Protocol Tasks proposal created 2025-10-20 (a record of the experimental tasks feature in the `2025-11-25` specification), addresses receivers, the side holding tasks, that do not implement this binding: they SHOULD document the limitation clearly. The reason given is that task results may then be accessible to any requestor able to guess the task ID.